**Why token counts alone miss code execution costs**

Multiplying input and output tokens by their prices does not give the full usage of a Claude API request that runs code in Anthropic's sandbox without web tools. A second measure, counted in time with a 5-minute floor, is tracked separately from tokens. That measure is execution time, the billing basis for the code execution tool unless the request includes `web_search_20260209`, `web_fetch_20260209` or a later version of either.